"Getting started" is the opening section of "AI Capabilities and Limitations", a 13-lesson course on Claude Academy. Three lessons make up the section. It begins with "Intro to AI Capabilities and Limitations", continues with "What We Mean by AI", and finishes with "How AI Gets Its Character". The Next Token Prediction section comes directly after it.